The `/new-sdk-app` command, which belongs to Anthropic's agent-sdk-dev plugin and scaffolds Claude Agent SDK applications, closes its setup plan with an optional item: the `.claude/` directory structure. Claude is told to offer to create a `.claude/` directory that holds agents, commands and settings. It is also told to ask whether the user wants any example subagents or slash commands.